**My Mac app using the Zoom Video SDK won't join a session. I figured the first thing to rule out is a bad token. Am I on the right track?**

You are. For a failed session join, the first check in the Video SDK macOS troubleshooting guide of the Zoom plugin (a partner-built Claude plugin in Anthropic's `knowledge-work-plugins` repository) is the token: verify that it is valid and look at its expiration.

The guide lists one more check for the same symptom, and it concerns credentials. Confirm that your app and your backend are using matching Video SDK credentials. Go through both items, since the guide gives them together as the checks for "Session join fails".